A contributor tightens the regular expression on a field in Anthropic's Terraform provider, and the compatibility check stays green. The reviewer, a cautious site reliability engineer, asks which kinds of rule can slip past it.

`tfcompat`, in anthropics/terraform-provider-anthropic, compares an OLD and a NEW build of the provider. Among value and field rules, it cannot detect:

- a value rule whose limit OLD never states in an error: regular expressions, silent custom checks, and semantic equality
- a length limit added to an attribute whose description lists its values
- a rule between two fields that OLD never allows together
- a plan-time rule that depends on a value other than the first two tried, on two fields being present together, or on one field changing alone

At create, only the first value is planned. The tightened regular expression fits the first item, so the reviewer examines it by reading the code.